A simpler protocol surface area was the gain attributed to removing Logging from the Model Context Protocol (MCP), a feature for server-to-client log messages whose own security implications were rated minimal. Taken together with Roots and Sampling, its deprecation was judged to improve security on balance and to add no fresh concerns. That net-positive verdict was given in SEP-2577, the deprecation proposal created on 2026-04-14.